**Laying out a response component for Claude API output with thinking. Answer on top, reasoning revealed afterward: is that the order Anthropic's streaming sample uses?**

It's the reverse. In Anthropic's example "Streaming thinking summaries," the summary of Claude's thinking is displayed first, and the answer follows it.

Timing is part of the pattern too. The thinking summary is shown as it arrives, so the user reads it while it streams in instead of receiving it in one piece at the end. A component that mirrors the example therefore has two stages in sequence: render the incoming summary of Claude's thinking, then render the answer.